**Who is Cox testing its agentic go-to-market system on, and what counts as success?**

As of Anthropic's June 29, 2026 case study, Cox Communications was running the pilot on small business buyers who purchase a single product digitally, a slice of the market that is challenging to serve with dedicated human attention. The target, not yet a result, was on the order of 1,000 new customers in four to six weeks.

The pilot was also meant to prove a pattern Cox could repeat across every function. Eric Pace, Cox's Head of AI, said: "It's a blueprint we can apply everywhere, ultimately driving toward our goal, which is to make the company 10x what it is."